**Which error an MCP skills server returns**

A client might request a skill the server does not serve, a file it does not know, or a directory URI that is not valid. All three cases produce the same JSON-RPC response in the MCP Skills extension: Invalid params, code `-32602`. When the failure occurs inside the server, the response is Internal error, code `-32603`. During loading, an unknown skill URI also stops the host from going further.